A food truck owner added something to Claude last week to help with customer messages, got interrupted by the lunch rush, and no longer remembers whether he finished linking his account. He also wonders how he would undo the link if he changed his mind.

What he added was the Instagram plugin from the Claude marketplace, and its `configure` component handles both questions. It explains how to connect an Instagram account to Claude through the plugin's connector, the included piece that connects to `mcp.lia.im`. It checks whether the account is connected, which settles his first doubt, and it covers disconnecting, which settles the second. The component is meant for moments when a user asks to set up, connect or configure the connection, so he can ask Claude to set up his Instagram connection.